**Did a profile update touch GitHub access?**

Not every edit to a Claude Code agent proxy profile (a reusable bundle of access policy) alters what it can reach on GitHub. When GitHub repository access did change, the Claude Compliance API feed at `GET /v1/compliance/activities` breaks the change down by GitHub App installation: one object per affected installation, each naming it in `github_installation_id`. When it did not, the list is empty. That optional list is `github_access_changes`, found on the `ccr_agent_proxy_profile_updated` activity, where `profile_id` (such as "capp_01HX...") says which profile was edited.